A supply chain director wants one view of a sourcing problem that began as an approved finding against a supplier, while the quality team needs its own. The supplier-quote-request skill in Claude for Manufacturing produces the Supply Chain command-center page, which holds the sourcing signal and the RFQ (request for quote) package. It comes as an artifact that the user places, and nothing is written to a system. The skill follows `shared/command-center.md` for it.

This page closes Chain 5, the plugin's chain that can pass an approved supplier-caused flag to the skill. The Quality-side page of that chain belongs to the `root-cause-capa` skill. One run therefore yields two pages for separate audiences: the director reads the Supply Chain page, and the quality team reads the other.